The CloudFormation template from the Claude Console's **Connect storage** dialog defines what a self-built Amazon S3 bucket needs for customer-owned storage in Enterprise Frontier Safeguards (beta). Copy its lifecycle rules, S3 Inventory configurations, and bucket policy, and add no other lifecycle rule. **Test setup**, the dialog's check of your setup, fails when the bucket lacks one of the template's required lifecycle rules or has another rule that expires objects.